**Q: I keep seeing a plugin called "Sales" for Claude. What is it for?**

Sales is a plugin listed in the Claude marketplace at claude.com/marketplace/plugins/sales. According to its listing, it helps with five areas of sales work: prospecting, outreach, pipeline management, call preparation and deal strategy. The plugin offers that help in two forms. The first is commands that you type, including `/call-summary`, `/forecast` and `/pipeline-review`. The second is skills that activate automatically when they are relevant, covering tasks such as account research, call prep and outreach drafting. The marketplace page has an "Add to Claude" link.